A maintainer of the Anthropic Ruby SDK fixes how streamed events are assembled into a final message. The regular tests pass, yet beta streams behave as if nothing changed. Her match arm named `Models::X` but not `Models::BetaX`, and CLAUDE.md in `anthropics/anthropic-sdk-ruby` warns that such an arm silently no-ops on beta streams.

The requirement behind the warning is that the accumulated message, the one the stream accumulator builds from events, has to equal the non-streaming `Message` in both GA and beta. Every field of `RawMessageDeltaEvent` and `MessageDeltaUsage`, and of their `Beta` twins, therefore gets folded in, and both `resources/**/streaming_test.rb` suites test it. She rewrites the arm in the `Models::X | Models::BetaX` shape that `MessageStream` already uses and adds coverage to the GA suite and the beta suite.